**What happens if I ask Claude Duet to buy something before I've set up any payment method?**

Claude Duet suggests connecting Shop Pay when you ask for something that needs a payment. Shop Pay is Shopify's wallet, and connecting it lets Claude Duet pay for purchases you approve. So if you ask it to order supplies before Shop Pay is linked, expect it to bring up the connection.

You can also set it up ahead of time: select your avatar in Claude Duet, select the option to connect payments, choose Shop Pay, then sign in to your Shop Pay account and approve access. Shop Pay is available only in Claude Duet, a research preview for Pro and Max plans in the US.